**We organize ClickUp into folders with lists inside them. My understanding is that the Claude connector can build that structure as well as the tasks. Do I have that right?**

You do. The ClickUp connector for Claude has tools for both lists and folders. Lists are managed with four tools: `clickup_create_list`, `clickup_create_list_in_folder`, `clickup_get_list` and `clickup_update_list`. Folders are managed with three: `clickup_create_folder`, `clickup_get_folder` and `clickup_update_folder`. Both kinds of item can therefore be created, retrieved and updated. For your layout, the relevant pair is `clickup_create_folder` to make a folder and `clickup_create_list_in_folder` to make a list inside one. All seven tools are named in ClickUp's Claude marketplace listing.